Two engineers at a travel startup both edit the same agent's instructions on a Friday afternoon. One is afraid of silently overwriting the other's change.

Updating a Claude Managed Agents agent creates a new version. As the launch-your-agent API reference describes it, the `version` field is optional. Passing the current version acts as a concurrency guard, and a mismatch returns 409. Omitting it gives last-write-wins. The cautious engineer includes it:

```bash
ant beta:agents update --agent-id "$AGENT_ID" --version "$AGENT_VERSION" --system "..."
```

The curl equivalent sends `version` and the changed fields to `/v1/agents/$AGENT_ID`. Omitted fields are preserved, but arrays are fully replaced, so sending `tools` with a single entry leaves only that entry. After a successful update, the saved `AGENT_VERSION` in `IDS.env` is bumped to the returned version.